Kwame runs operations for a bike-sharing service that stores its ride events in Elasticsearch. He wants unusual patterns in those events flagged by machine learning, and he needs to set that up and switch it on and off.

The elasticsearch-anomaly-detection skill, included in the Elastic plugin for Claude, creates and manages Elastic ML (machine learning) anomaly detection jobs via the API. It is meant for three kinds of work: setting up jobs on an index or data stream, configuring jobs and datafeeds, and opening, starting or stopping them. Kwame's case fits all three. A job can be set up on the index or data stream that holds his ride events, configured with its datafeed, then opened and started, and later stopped. Interpreting the resulting scores belongs to a separate skill in the plugin, elasticsearch-anomaly-detection-explainer.